**What `TUNNEL_ID` and `TUNNEL_DOMAIN` look like**

`TUNNEL_ID` and `TUNNEL_DOMAIN` identify a Claude Enterprise MCP tunnel in the `.env` file of a Docker Compose install. Their values resemble these:

```bash
TUNNEL_ID=tnl_01...
TUNNEL_DOMAIN=abc123.tunnel.anthropic.com
```

An additional install of a tunnel that already exists reuses both values unchanged. The stack's setup component has no way to notice an incorrect domain, so ask an Owner (Owner or Primary Owner) to check the pair against the tunnel's page in claude.ai. On a Helm install, the file to check is `values.yaml`.